**Q: My understanding is that once Chat and Cowork merge, people will handle both quick questions and bigger pieces of work in the same spot. Have I got that right?**

Yes, that matches how Anthropic describes it. Unified Claude is the name for the merging of Chat and Cowork, and Anthropic calls it "one place for everything from asking a quick question to producing a deliverable with a full analysis." The description marks out two ends of a range. At the light end is a short question that needs an answer. At the heavy end is a deliverable backed by a full analysis. Anthropic's claim is that both ends, and the work between them, belong in the same Claude experience.